# Five incomplete cleanups of a Claude conversation history

Claude's `thinking` blocks are valid only while the history before them is unchanged, which tempts developers to clean up halfway. When a secret, personal data that must be deleted, or injected text is involved, safety and privacy outrank the thinking.

**1. Editing only the message where the secret first appeared.** It must leave every message and summary that holds it, plus `system` and `tools`. If a compaction block (the summary standing in for older turns) contains it, delete that block and start from a summary you write.

**2. Leaving the thinking in place.** Any later `thinking` or `redacted_thinking` block can repeat the text, and you can neither read nor edit its contents. Delete every such block after the first appearance. If the text was in `system` or `tools`, delete all of them.

**3. Relying on `"drop_block"`.** This value of `prefix_mismatch_behavior` keeps requests succeeding by dropping invalid blocks, but the blocks remain in your stored history.

**4. Deleting a poisoned `tool_result` outright.** Its `tool_use` still needs a result. Keep the block, replace the content with a short note, and delete the thinking that follows. Then review the tool calls made since that result and undo those that need undoing.

**5. Restoring the text because the removal counts as an edit.** The removal was deliberate and should stand. The case that does call for a code change is a harness that redacts already-sent turns as a routine. Move that redaction ahead of the first send, so that the history never has to be altered afterward.